To judge a single message in a compliance review case (messages that Anthropic flagged for an organization's review), the caller copies an `item_id` from the case's `transcripts` and pairs it with a `determination`. A message judged `violation` may also carry a `policy_category`, drawn from the same values as the request's `policy_categories`. A message judged `no_violation` should have that field omitted. Each such object is one entry in `verdicts` on the beta Respond to Review Case endpoint of the Claude API.

```json
{
  "determination": "no_violation",
  "item_id": "item_id"
}
```